A marketing agency's review bot comments on pull requests to its Claude Enterprise plugin repository. It blocks merges on any finding at all, and authors complain about being stopped for a stray key in `plugin.json`.

The validation report from the Plugins API (Claude Enterprise only; `validate_repository` or `validate_archive`) already separates severity. `valid` is `true` when `marketplace.json` is well-formed and `plugin_errors` is empty, and warnings never make it `false`. `plugin_errors` holds one `{name, error, error_code}` for each plugin a marketplace synchronization would skip. `plugin_warnings` holds one `{name, warnings: [{message, error_code}]}` for each plugin with warnings, such as:

```json
{
  "name": "release-notes",
  "warnings": [
    {
      "message": "plugin.json has unrecognized top-level keys: owners",
      "error_code": "marketplace_sync_plugin_unrecognized_keys"
    }
  ]
}
```

The bot can block when `valid` is `false` and post warnings as comments.